Autocomplete isn't helping a developer at a florist. Her delivery agent needs two kinds of reply, a yes or no on a pending action and the output of her own ordering function, and she keeps hunting for a separate method for each.

The Claude Managed Agents TypeScript SDK has one method for both: `client.beta.sessions.events.send`. The first argument is the session ID. The second is an object holding an `events` array, and each event's `type` says what kind of reply it is. Here `event` is the `agent.custom_tool_use` event being answered:

```typescript
// Approval decision
await client.beta.sessions.events.send(session.id, {
  events: [{ type: "user.tool_confirmation", tool_use_id: event.id, result: "allow" }],
});

// Output of the custom tool
await client.beta.sessions.events.send(session.id, {
  events: [
    {
      type: "user.custom_tool_result",
      custom_tool_use_id: event.id,
      content: [{ type: "text", text: "Order placed." }],
    },
  ],
});
```

Even a single event goes inside the array.